Sending `ThinkingConfigAdaptive` to Claude Opus 5.6, Claude Sonnet 5.6 or Claude Opus 5.5 produces the same behavior as omitting `.thinking(...)` altogether. Thinking on these models is always on, so the Java request needs no thinking setting to get it. The control that matters on the Claude API for these three models is effort, which steers how deeply they think. This request has no `.thinking(...)` call and still runs with thinking, at `XHIGH` effort:

```java
MessageCreateParams params = MessageCreateParams.builder()
    .model("claude-opus-5-6")
    .maxTokens(16000L)
    .outputConfig(OutputConfig.builder()
        .effort(OutputConfig.Effort.XHIGH)
        .build())
    .addUserMessage("Find the race condition in this scheduler design.")
    .build();
```